A funeral home's scheduling agent works through long sessions in a calendar application, and its developer has two worries: the token count and the number of pictures piling up in each request. She hopes that one mechanism for emptying old tool output will settle both.

That mechanism is tool result clearing, and for Claude's computer use tool it addresses only the first worry. Clearing saves tokens, and it does so without invalidating Claude's thinking. Cleared screenshots, however, still count toward the Claude API's limits on image count and request size. A session can look lean in tokens and still run into those limits.

She can keep clearing for its token savings, but she needs a second measure for the limits. If her model has preserved thinking, that measure is on-demand compaction (in beta). If it doesn't, she prunes, removing older screenshots from the history herself.